**`success: false` results in the email-agent demo**

A result object with `success: false` and an explanatory `message` is how action failures are reported in the email-agent demo, a TypeScript project in the anthropics/claude-agent-sdk-demos repository. Actions are one-click chat operations built from templates, each with a parameter schema and a handler function. The Actions Specification (v2) returns this object in three error cases: an invalid template, missing or invalid parameters, and an error thrown by the handler. The handler case looks like this:

```typescript
return {
  success: false,
  message: `Action failed: ${error.message}`
};
```